`Approve` and `Deny` on `client.Beta.Organization.ConnectorRequests` are the beta methods in the Anthropic Go SDK that decide a connector request. `Approve` sends POST /v1/organizations/connector_requests/{directory_connector_id}/approve, and `Deny` sends POST /v1/organizations/connector_requests/{directory_connector_id}/deny. Each takes a `directoryConnectorID` string plus its own params type, and each returns `*anthropic.BetaConnectorRequest`. With an SDK `client` and a `context.Context` called `ctx`:

```go
var body anthropic.BetaOrganizationConnectorRequestApproveParams
approved, err := client.Beta.Organization.ConnectorRequests.Approve(ctx, directoryConnectorID, body)

var params anthropic.BetaOrganizationConnectorRequestDenyParams
denied, err := client.Beta.Organization.ConnectorRequests.Deny(ctx, directoryConnectorID, params)
```